Staying under 3.75 megapixels is no guarantee that a screenshot fits. A 1936x1936 image has 3,748,096 pixels, but each side divided by 28 rounds up to 70, and 70 × 70 = 4,900 is above the allowed 4,784. The megapixel figure is only an approximation. What Claude Opus 4.7 and later (the high-resolution tier) enforce is the visual-token total, `⌈width / 28⌉ × ⌈height / 28⌉`, so computer use screenshots for these models on the Claude API are sized against that number.